**Best way to manage agent and environment definitions for Claude Managed Agents? PHP app.**

Write them as files, keep those files in version control, and sync them with `ant apply`, a command of Anthropic's `ant` command-line tool. That is the recommended approach, and it covers both kinds of resource: agents, which hold the `model`, `system` prompt and `tools`, and environments, which carry configuration such as networking and are referenced when a session starts.

The Anthropic PHP SDK can also create both through `$client->beta->agents->create` and `$client->beta->environments->create`. Those beta calls are there for cases where you must provision from code. When you have a choice, prefer the files and `ant apply`, and let your PHP application start sessions using the agent ID you stored.